**Why do my Claude Code Remote Control sessions start with my hostname, and can I change that?**

Remote Control lets you control a Claude Code session from claude.ai or the Claude app. When you don't set an explicit name, Claude Code generates one with a prefix that defaults to your machine's hostname, giving names like `myhost-graceful-unicorn`. Set your own prefix with `--remote-control-session-name-prefix <prefix>`:

```bash
claude remote-control --remote-control-session-name-prefix dev-box
```

Setting the `CLAUDE_REMOTE_CONTROL_SESSION_NAME_PREFIX` environment variable does the same thing. Either way, the prefix applies only to auto-generated names, not to sessions you name yourself.